**Architecture briefing: Claude inside JAKALA**

This briefing describes how JAKALA, a data and AI company, had deployed Claude at the time of Anthropic's case study.

**Two layers.** The productivity layer is Claude Enterprise, rolled out to more than 3,000 employees. The production layer is a network of agents built on the Claude Agent SDK.

**Model assignment.** Within the production layer, work is divided among three models:

- Claude Opus 4.6 takes the most demanding analytical work.
- Claude Sonnet 4.6 is the default for agentic workflows.
- Claude Haiku 4.5 handles high-volume, latency-sensitive steps.

**Performance Agents.** Every major client account runs its own network of these specialized agents. Their coverage spans search and shopping, programmatic, social platforms, creative-asset diagnostics, and incrementality reads. Using MCP (Model Context Protocol), each one connects to two places, the client's ad accounts and JAKALA's geo-intelligence engine. It reasons across the combined data, flags anomalies, and proposes actions. The agents propose, and a human pod then reviews, approves, and executes.

**JHexagon.** One of the proprietary products on this stack, JHexagon uses Claude Opus 4.6 to reason over multi-channel signals and 400+ external data sources. Its output is a recommendation on how a client should allocate marketing spend at the micro-territory level.

**Access.** JAKALA does not use a single route to Claude. It picks the surface that fits each client's infrastructure: Claude on Amazon Bedrock, Claude on Google Cloud Agent Platform, or the Claude Platform directly with the API. According to JAKALA's Marco Di Dio Roccazzella, going through Bedrock or Google's Agent Platform let the company inherit controls that clients had already settled around AWS or GCP.